Svetlana, who automates reports for a property manager, has three near-identical functions for adding to a chat history: one for typed strings, one for lists of function results, and one for Claude's replies. With the Anthropic Python SDK on Google Cloud's Vertex AI, one helper per role can handle all three inputs by checking for the `Message` type:

```python
from anthropic.types import Message

def add_user_message(messages, message):
    user_message = {
        "role": "user",
        "content": message.content if isinstance(message, Message) else message
    }
    messages.append(user_message)

def add_assistant_message(messages, message):
    assistant_message = {
        "role": "assistant",
        "content": message.content if isinstance(message, Message) else message
    }
    messages.append(assistant_message)
```

A complete message object contributes its `content`, while anything else is stored as given. Each helper therefore accepts a string, a list of blocks, or a full message. Tool conversations need that flexibility, because Claude's responses can contain both text and tool use blocks.